**SNOMED CT Terminology: the `snomed_` tools**

The SNOMED CT Terminology connector, which gives Claude access to the SNOMED CT clinical terminology, has seven tools whose names begin with `snomed_`. All seven are read-only, like the rest of the connector's tools. Three of them share the longer prefix `snomed_get_`, and the complete group is:

```
snomed_expand
snomed_get_ancestors
snomed_get_children
snomed_get_descendants
snomed_lookup
snomed_subsumes
snomed_validate_code
```